`thinking: {"type": "between_tools"}` is the Claude API setting that runs Claude Sonnet 5.5 without up-front thinking, meaning no reasoning pass before the reply begins. Among the model's thinking settings, none sits lower. An integration that has thinking turned off today should move to this value when it adopts Claude Sonnet 5.5, and should send it at `high` effort or below. The request field looks like this:

```json
{"thinking": {"type": "between_tools"}}
```